# Why a one-word edit to a tool description empties the Claude API cache

Consider a travel assistant whose `tools` array ends with this entry:

```json
{
  "name": "get_time",
  "description": "Get the current time in a given time zone",
  "input_schema": {
    "type": "object",
    "properties": { "timezone": { "type": "string" } },
    "required": ["timezone"]
  },
  "cache_control": { "type": "ephemeral" }
}
```

Because the marker sits on the last tool, the Claude API caches every definition from the first tool down to this one. Tools occupy the front of the prefix hierarchy, ahead of `system` and `messages`. Changing "current" to "local" in the description therefore modifies a tool definition and invalidates all three caches. On models with preserved thinking the edit also invalidates the thinking blocks after it, so a request that sends them back can get a 400 error; appending a message to change tools avoids that.

Growing the set of capabilities need not carry this cost. A tool marked with `defer_loading` stays out of the system-prompt prefix. When tool search, the feature that lets the model find tools on demand, discovers it, the definition arrives inline as a `tool_reference` block in the conversation history. The assistant can open with `get_time` and a few other always-loaded, cached tools, pick up more along the way, and hit the same cache on each turn.

Strict mode involves a second cache, for its grammar. On Claude 5.5 and earlier models, that grammar is constructed from the complete tool list, deferred tools included, so loading tools dynamically preserves grammar caching too.